**`mount_path` rules in an `s3_mount` entry**

`mount_path` says where an S3 folder of skills is mounted in the sandbox, in an `s3_mount` skill entry of the beta Create Agent endpoint for Claude Managed Agents on Amazon Bedrock. It is a path under `/mnt/` made of letters, digits, `.`, `_`, `-` and `/`. It has no empty, "." or ".." segment and no trailing `/`. The limit is 1024 characters in total and 255 in each segment. `/mnt/workspace`, `/mnt/memory` and anything under either are not allowed.

```json
{"mount_path": "/mnt/skills"}
```